`config()` and `authorize()` are two core methods of the Zoom Apps SDK (`@zoom/appssdk`), according to the zoom-apps-sdk skill in the partner-built Zoom plugin for Claude. `config()` initializes the SDK and requests capabilities, which are the SDK APIs the app intends to use. `authorize()` triggers In-Client OAuth, an authorization flow that runs without a browser redirect.

```javascript
import zoomSdk from '@zoom/appssdk';

const configResponse = await zoomSdk.config({
  capabilities: ['getMeetingContext', 'authorize', 'onAuthorized'],
  version: '0.16'
});
```